The code execution tool, the MCP connector, the Files API and prompt caching for up to one hour are four capabilities that Anthropic announced for the Anthropic API on May 22, 2025. MCP stands for Model Context Protocol. Anthropic presented the four as ways for developers to build more powerful AI agents, and all of them were made available in public beta on the Anthropic API at the time of the announcement.